After installing the software that exposes an internal HR handbook server to Claude, a developer wants evidence that Anthropic let it in. So far he has only confirmed that the containers started.

An MCP tunnel in Claude Enterprise records that evidence in the tunnel client's log. Search it for `relay authenticated`, which shows that Anthropic accepted the install's connect token. On Docker Compose, run this in the deployment directory:

```bash
docker compose logs tunnel-client | grep -E "relay authenticated|at capacity"
```

Healthy output has two properties: the `relay authenticated` lines list your route names, and no `at capacity` line appears. These lines don't prove that the connection is current, so a test tool call follows once the server has a connector. For a research preview tunnel in claude.ai, the check applies only on release 3.0.0 or later.